A food-delivery company's support assistant uses an MCP tunnel in Claude Enterprise to look up orders. After the move to an HTTP forward proxy, the tunnel client's `doctor` command, which shows how the client connects to Anthropic, never mentions the proxy for one hostname. Tool calls still work, so the team is tempted to ignore it.

They should stop and fix it. Each of the two `relay.anthropic.com` hostnames needs a `path` line that names the forward proxy, and a client without the address loses its connection when the direct route closes. The repair has three parts:

1. Set the forward proxy's address for the tunnel client. On Helm, it goes under `tunnel.client.extraEnv`.
2. Remove any `NO_PROXY` entry that matches the hostname.
3. Apply the change to the stack.

Afterward, they run `doctor` again and keep the direct route open until it passes.